**Download File on Microsoft Foundry**

Download File on Microsoft Foundry returns the content of the file identified by `$FILE_ID`, as long as a tool generated it. The hostname begins with the Foundry resource name in `$ANTHROPIC_FOUNDRY_RESOURCE`, and the path starts with `/anthropic` before `/v1/files`. The curl request authenticates with the `api-key` header, which holds `$ANTHROPIC_FOUNDRY_API_KEY`.

```bash
curl https://$ANTHROPIC_FOUNDRY_RESOURCE.services.ai.azure.com/anthropic/v1/files/$FILE_ID/content \
    -H 'anthropic-version: 2026-10-21' \
    -H "api-key: $ANTHROPIC_FOUNDRY_API_KEY"
```